**One run of the Apollo `sequence-load` skill, in order**

This timeline follows the eight steps of `/apollo:sequence-load`, a skill in the partner-built Apollo plugin for Claude Code and Cowork that loads leads into an outreach sequence.

**Step 1, parse the input.** Targeting criteria and sequence information are extracted from the user's request.

**Step 2, find the sequence.** The target sequence is located in Apollo.

**Step 3, get the email account.** The sending account is settled.

**Step 4, find matching people.** Candidates are previewed for the user's approval.

**Step 5, enrich and create contacts.** Approved leads go to `mcp__claude_ai_Apollo_MCP__apollo_people_bulk_match`, no more than 10 in a call. Each person is identified by `first_name`, `last_name` and `domain`, and `reveal_personal_emails` is set to `true`. Every enriched person then becomes a contact through `mcp__claude_ai_Apollo_MCP__apollo_contacts_create`, which receives `first_name`, `last_name`, `email`, `title` and `organization_name`. A `direct_phone` or `mobile_phone` is included when one is available, and `run_dedupe` is `true`. The IDs of all created contacts are gathered for the next step.

**Step 6, add to the sequence.** The collected contacts are enrolled.

**Step 7, confirm enrollment.** Claude is told to report the sequence name, how many contacts were added, which address is sending and how many credits were used, followed by a table with these columns:

```
| Name | Title | Company | Email |
```

**Step 8, offer next actions.** The run closes by asking the user what to do next.